A field support engineer looks after an office where half the staff use Macs and half use Windows PCs. He has to copy out each person's Claude data from Office and needs the right command for both systems.

The claude-for-msft-365-install plugin, in Anthropic's anthropics/financial-services repository, ships one script per platform for Claude Office add-in data. On macOS, the first line lists the data and the second exports it:

```bash
./scripts/export-addin-data.sh                       # macOS: list
(umask 077; ./scripts/export-addin-data.sh --out ~/claude-export)
```

On Windows, the PowerShell script follows the same pattern:

```powershell
.\scripts\export-addin-data.ps1                      # Windows: list
.\scripts\export-addin-data.ps1 -Out "$env:USERPROFILE\claude-export"
```

The option is spelled `--out` on macOS and `-Out` on Windows. Each export includes sign-in credentials and connector tokens along with conversation text, so he treats the output folder as a secret.